**Cancelling Claude's question while typing a custom answer in vim mode**

Suppose Claude asks a question in a Claude Code session, you start writing an answer of your own in the row labeled `Other`, and then you decide to drop the question. With vim editor mode on, the way out is two presses of `Esc`. Anyone who wants one-press cancellation can get it by binding a different key to the action of cancelling the question.